An expense tracker writes Claude's JSON into spreadsheet columns by taking the first value as the date, the second as the merchant and the third as the amount. Some rows end up with a note in the amount column. The note is an optional field.

The code relies on an order that structured outputs, the Claude API feature that makes Claude follow a JSON schema, only partly keeps. In JSON outputs, required properties stay in the order given by the schema's `properties`. Optional properties can, with most schemas, show up at any position. For strict tool inputs, meaning the inputs of tools marked `strict: true`, properties can come in any order.

The developer should read each value by key rather than by position: look up `date`, `merchant` and `amount` by name, then place them in the matching columns.